"Why would a finance app let me look at my numbers somewhere other than its own screens?" a freelance illustrator asks after noticing that his budgeting app can be linked to an AI assistant. The app is Copilot Money, which tracks spending, budgets, investments, and net worth, and it gives its reason on its Claude marketplace listing: "We believe people should be able to see their own financial data wherever they choose, and this connector makes that seamless." Both the belief and the word "seamless" are Copilot Money's own statements. The connector is the link that lets Claude draw on a user's Copilot Money data. In practice, the illustrator adds it from claude.com/marketplace/plugins/copilot-money, signs in, and can then ask questions in Claude that are answered from his own financial records.